**Choosing a skill in Windsor.ai for E-commerce by platform**

Eight skills come with the Windsor.ai for E-commerce plugin for Claude: `amazon-seller-central`, `ecommerce-get-started`, `ecommerce-insights`, `ecommerce-manage`, `google-merchant-center`, `klaviyo`, `shopify` and `woocommerce`. Five of them match a single platform, and this guide pairs each with the requests it covers.

**If the question concerns a Shopify store,** the match is `shopify`. It analyzes and updates the store, and it covers customers, discounts, inventory, products, variants, refunds, orders, sales, revenue and average order value.

**When the store runs on WooCommerce,** `woocommerce` applies. It answers on coupons, stock, products, revenue and orders. Changing an order status and updating a product are also within its scope.

**For selling on Amazon,** `amazon-seller-central` analyzes Amazon Seller Central sales and updates listings. It fits questions on inventory and on sales, orders, units, revenue, sessions or conversion by ASIN or SKU, which are product identifiers.

**A question about a product feed or Shopping results** belongs to `google-merchant-center`, which analyzes and updates Google Merchant Center products. The results it covers include clicks, impressions and CTR (click-through rate) by product.

**Email and SMS performance** falls to `klaviyo`. This skill analyzes that performance in Klaviyo and manages flows. It covers campaigns, flows, lists, and metrics such as opens, clicks, conversions and revenue.